# Worked example: inspecting a new 12-slide deck

Suppose a user asks Claude for a 12-slide presentation, and Claude is following the pptx skill from Anthropic's anthropics/skills repository on GitHub. This skill, in `skills/pptx/SKILL.md`, is the set of instructions and scripts that Claude loads when a PowerPoint file is involved.

**Step 1: build.** For a new deck, the skill calls for a script that uses the npm package `pptxgenjs`. No installation comes first, since the skill treats the package as preinstalled. Installing it is the right move only when `require('pptxgenjs')` fails. Assume the script writes `output.pptx`.

**Step 2: render.** Four commands, run in sequence, turn the deck into one image per slide:

```bash
python scripts/office/soffice.py --headless --convert-to pdf output.pptx
rm -f slide-*.jpg
pdftoppm -jpeg -r 150 output.pdf slide
ls -1 "$PWD"/slide-*.jpg
```

**Step 3: read the filenames.** The skill notes that `pdftoppm` pads its numbers with zeros according to page count. A 12-page PDF falls in the 10-99 range, so the files run from `slide-01.jpg` to `slide-12.jpg`. A deck under 10 pages would begin at `slide-1.jpg`, and one of 100 pages or more would begin at `slide-001.jpg`.

**Step 4: view.** The final command prints an absolute path for each image. The skill tells Claude to hand those printed paths directly to the view tool and inspect every slide, checking first for text that overflows or is cut off at a box or slide boundary.